**Questions and answers: Lesson 3 of Teaching AI Fluency**

**What is Lesson 3 of Claude Academy's Teaching AI Fluency course?**
It is titled "The Description-Discernment loop" and is listed at 30 minutes. It includes a video, key takeaways, an exercise and reflection questions.

**What does it prepare an instructor to teach?**
The lesson deals with the moment-to-moment craft of building cognitive environments, which are the settings of shared context where humans and AI work together effectively.

**Is this a lesson about writing clever prompts?**
No. The course observes that "prompt tricks" are often what students have in mind when they arrive. The understanding that they need is more sophisticated than that, and it concerns forming real collaborative relationships with AI.

**What does a successful cognitive environment contain?**
The course names three components. The human and the AI have a shared vocabulary. Their interaction follows established patterns. There are also mechanisms that let later exchanges build on previous ones. A student who agrees on a name for a recurring idea with the AI and uses that name in later messages, for example, is building shared vocabulary.

**Where does the course cover grading students on these skills?**
Assessment comes in the next lesson. There, instructors learn to assess their students' AI Fluency with outcome-based, process-based and reflection-based strategies, and they learn to write rubrics that capture the 4D competencies.